The head of publishing at a brokerage checks every research document for house style before release. He asks what format and typeface to expect if analysts draft first-time coverage reports with Claude, and whether the typeface can be changed.

The initiating-coverage skill, found in the equity-research plugin of Anthropic's anthropics/financial-services repository on GitHub, addresses both points. It says that its comprehensive first-time coverage reports follow institutional standards, which it describes as "JPMorgan, Goldman Sachs, Morgan Stanley format". For the typeface, it sets Times New Roman as the default font throughout all documents.

That default holds unless the user specifies otherwise. An analyst who says nothing about fonts is covered by the Times New Roman rule, while one whose firm uses a different typeface can name it in the request.